An owner using Anthropic's Small Business plugin can set a brand look and an output preference once, and every page and document the plugin generates afterward follows them automatically. The owner first meets this setup during onboarding, where it runs as part of the `smb-onboard` skill, and can return to it separately at any later time. The skill responsible is brand-style, found in the anthropics/knowledge-work-plugins repository on GitHub.